"Add a progress indicator to the setup flow" is a recommendation that can be acted on, while "Improve onboarding" is not. The difference between the two is specificity: the first names a concrete change and the second names only a general aim. This contrast is the example that Anthropic's product-management plugin uses, in its synthesize-research skill, to explain that research recommendations need enough detail for someone to act on them.